**`ENABLE_TOOL_SEARCH=false`**

Setting the `ENABLE_TOOL_SEARCH` environment variable to `false` switches off tool search in the Claude Agent SDK. Tool search is the feature, on by default, that withholds tool definitions from the context window and lets the agent find them on demand. With the variable at `false`, nothing is deferred: all tool definitions are loaded into context on every turn.